**Good news, Claude's token counter didn't reject my request with the advisor tool. So that number is the full token footprint of the run, right?**

Not the full run. The advisor tool is the only server tool that Claude's token counting endpoint (`messages/count_tokens`) supports, but the count has a limited scope: it covers only the executor's first sampling call, meaning the first call of the model running your request. Anything beyond that first call is outside the `input_tokens` figure you received.

When you need the tokens that a request with server tools actually used, check the `usage` object in the Messages API response.